Proof that the AI investment at Cox Communications had paid off would come, Eric Pace said, from handling the full lifecycle of an entire business-to-business segment with people auditing the right parts of the flow instead of being at the helm. Pace, the company's Head of AI, was speaking to Anthropic in a Q&A published June 25, 2026, about work still under construction: Cox's prospect-to-order agentic function for B2B marketing.